A puzzling entry turns up in the logs of a beekeeping journal app: `thinking_mismatch_allowed`, on a Claude Haiku 5.5 request that had reasoning switched off. Earlier turns used reasoning, and the app had since corrected a hive weight in an old message.

The entry comes from the preserved-thinking prefix check on the Claude API, which tests whether the conversation before each replayed `thinking` block is unchanged. On Claude Haiku 5.5, disabling thinking does not exempt blocks already in the history. An edited history sent with `thinking: {"type": "disabled"}` and only the feature's beta header was observed to list `thinking_mismatch_allowed`, the record of a block that failed the check without causing an error.

The log is reporting the weight correction. The app can append corrections as new messages, or strip the thinking blocks from the edited turn on.